The developer of a restaurant chain's scheduling assistant has a Claude Enterprise MCP tunnel whose setup failed with the token it was given. His workaround so far has been to rerun the same command and hope it passes.

Repeating it is the wrong repair here. Setup needs a token for some work, such as adding its certificate authority (CA) to the tunnel. When setup needs a token and has none that is valid, it has to be run with a new setup token.

He asks an Owner (Owner or Primary Owner) to create a setup token for this tunnel under **Setup tokens** on the tunnel's page in claude.ai. On Helm, he stores the token in the `tunnel-setup` Secret before running setup. On Docker Compose, he pastes it at a prompt. If the new token fails the same way, he contacts his Anthropic account team.